**Guidelines generated from discovery. Does enforcement pick them up automatically?**

It does. The discover-brand skill in Tribe AI's Brand Voice plugin for Claude Cowork states that once guidelines are generated from discovery, brand voice enforcement uses them automatically. Discovery is the search across connected platforms for style guides, decks, templates and transcripts, and it produces a discovery report. That report feeds guideline generation, and the resulting guidelines are what enforcement draws on. Note the condition: automatic use begins once the guidelines have been generated, so it is the guidelines, and not the discovery report by itself, that enforcement is described as using.